**Q: I'm writing one renderer for all document citations. Which fields are shared, and which depend on the type?**

The three document citation types in a Claude Messages API response, found in the `citations` array of a `text` block, share four fields besides `type`: `cited_text` (string), `document_index` (number), `document_title` (string or null) and `file_id` (string or null).

They differ in the pair of numbers that marks the cited range:

| `type` | Start field | End field |
|---|---|---|
| `char_location` (plain text) | `start_char_index` | `end_char_index` |
| `page_location` (PDF) | `start_page_number` | `end_page_number` |
| `content_block_location` (content document) | `start_block_index` | `end_block_index` |

Render the shared fields once, allow for nulls in `document_title` and `file_id`, and switch on `type` for the range.